Six columns are the ones that get used in the prospect spreadsheet, and they come first: Rank, Company, Why now, Contact, Contact route and Contact confidence. Nine more follow as evidence, in this order: Fit score, Signal score, Reachability score, Total score, Size, Location, Signal source, Warm path and Notes. Together they make up the 15-column XLSX layout specified in the output template of lead-finder, a skill in Anthropic's Small Business plugin.